"Does switching this on create a second archive of everything we type?" a dairy cooperative's operations manager asks the developer who is connecting a prompt-approval service to Claude. He is drawing a system map and wants each data store marked.

The feature is Inference hooks, which lets a Claude Enterprise organization get an allow or deny verdict from its own AI security server before inference. The Inference hooks system keeps no copy of its own of prompt or response content. It stores two things: the hook configuration, and metadata about hook activity such as verdicts, timestamps and request identifiers.

Conversations are still stored elsewhere. The Claude product that employees use keeps prompts and responses under its own data retention rules, and it does so whether hooks are on or off. On the map, conversation content belongs with the product, and the hooks system gets configuration and metadata only.